Cross-posting is how Claude Managed Agents (beta) brings a subagent's request to your client. A subagent is an agent working in its own session thread. When it needs permission to run a tool, or the result of a custom tool, the server copies the event to the primary thread, which is the stream at `/v1/sessions/{session_id}/events/stream`. The copied event carries `session_thread_id`, identifying the thread that the request came from. Permission requests occur under the `always_ask` policy, and under `auto` when the server reaches no determination.